**How do I tell Claude Code where to download each plugin in my marketplace, and why do examples have `source` twice?**

Every plugin entry in `marketplace.json` has a `source` field that says where Claude Code fetches that one plugin. It takes one of two shapes: a relative path string, or an object. The object has a `source` key of its own that names the type, which explains the repetition:

```json
{ "name": "formatter", "source": { "source": "github", "repo": "your-org/formatter" } }
```

The outer `source` is the entry's field, and the inner one selects the type. Seven plugin source types exist: relative path, `github`, `url`, `git-subdir`, `npm`, `archive`, and `command`. Only the relative path is written as a plain string.